A description, an uploaded file or a web page can each serve as the basis for a new Jotform form made through Claude. The result may be a form, a survey, a registration, RSVP, feedback or order form, or a quiz, and copying or importing a form that already exists is possible too. In the Form Creator plugin, the skill that does this work is create-form.